**We keep an internal catalog of our Claude Code skills, and a script of ours reads each `SKILL.md`. Where should our custom fields live?**

Under `metadata`. This frontmatter field is a free-form YAML map for your own key-value data, such as catalog or entitlement fields, which your tooling reads from the file. Claude Code doesn't act on what's inside.

```yaml
---
name: api-conventions
description: API design patterns for this codebase
metadata:
  catalog-id: api-001
  owner: platform-team
---
```

Observe two rules. The value has to be a map, since Claude Code drops anything else, such as a plain string. Also avoid reusing frontmatter field names, `paths` for example, as keys inside the map.